The `usage` object in a Claude API response gives the thinking count one level down, inside `output_tokens_details`:

```json
{
  "usage": {
    "input_tokens": 64,
    "output_tokens": 505,
    "output_tokens_details": {
      "thinking_tokens": 163
    }
  }
}
```

In this response, 505 output tokens are billed. The 163 `thinking_tokens`, spent on Claude's reasoning before the answer, are part of the 505 and not an addition to it. With streaming, `output_tokens_details` appears in the final `message_delta` event and nowhere else.